**Q: What does `reg-feed-watcher` in claude-for-legal actually do?**

It is a skill in the regulatory-legal (Regulatory Counsel) plugin of the GitHub repository anthropics/claude-for-legal. When run, it checks regulatory feeds and reports what is new since the last check. The results pass through your materiality threshold, the plugin's record of what "material" means to you, and whatever remains is categorized by materiality tier. The skill takes one optional argument, `--since DATE`, which its argument hint shows as:

```
argument-hint: "[optional: --since DATE]"
```

The plugin's README describes every output as a draft for attorney review and not a legal conclusion, so a lawyer still reviews, verifies and decides.